Over lunch, a museum's most generous donor told Adaeze, the advancement director, that $250K is her ceiling. Adaeze's plan had counted on a larger lead gift, the single biggest donation in the campaign, and she needs to see what else has to shift.

In the Claude app conversation where Claude drew her gift pyramid (the goal split into tiers from the lead gift down), she can ask for a redraw with that constraint: "Redraw this assuming our lead gift tops out at $250K. What does that do to the rest of the pyramid, and where does the pressure move?" The cap matters because the top of the pyramid carries most of the weight: standard campaign math puts roughly a third of the goal in the top one or two gifts. Limiting the lead gift therefore changes everything below it.